**"Organization Admin" in the List Compliance Roles example**

"Organization Admin" is the `name` of the role shown in the example 200 response of List Compliance Roles, the Claude Compliance API endpoint at `GET /v1/compliance/organizations/{org_uuid}/roles`. Its `description` reads "Full administrative access to organization settings and members". The role is the single entry in that example's `data` array:

```json
"description": "Full administrative access to organization settings and members",
"name": "Organization Admin"
```